**Is the workflows setting on `anthropic_beta_agent` shaped the same way as the subagents one, with an empty off option and an on option that takes more settings?**

Yes. In the Anthropic Terraform provider, `multiagent.multiagent_20261001.workflows` determines whether the agent can start workflow runs, and it has two optional nested attributes. `disabled` has no fields. `enabled` accepts the optional `inline_agents` and `predefined_agents` attributes, the same two names that appear under `subagents.enabled`. Since both are optional, an empty `enabled` object is valid, and the resource's example usage writes it that way:

```terraform
# On
multiagent = { multiagent_20261001 = { workflows = { enabled = {} } } }

# Off
multiagent = { multiagent_20261001 = { workflows = { disabled = {} } } }
```